**Risk register: adopting Enterprise Frontier Safeguards (EFS, beta) on Claude Platform**

**R1. Wrong use type chosen.** Before the terms are accepted, the Verification Portal (portal.anthropic.com) can ask how our organization and those linked to it are used, and whether each processes protected health information (PHI). The use answer can apply immediately. **Customer use** ends access that is only for internal use and can block some requests.
*Recovery:* only by contacting Anthropic support; we can't return to **Internal use** ourselves.

**R2. No-PHI record placed on the wrong organization.** A linked organization without PHI and without EFS access can answer the PHI question through **Change**, at the end of the portal's **Enterprise Frontier Safeguards** page. A company with a Business Associate Agreement (BAA) and Legacy Zero Data Retention (ZDR) must not answer **No** for its current organization, which might already hold PHI.
*Recovery:* only Anthropic support can remove the record, and removal can end EFS access and make API requests fail.

**R3. Access Transparency turned on unplanned.** Accepting the terms enables an Organization Admin to turn off Anthropic Human Review. On Claude Platform or Claude Models on Google Cloud (Anthropic managed), doing so for a workspace turns on Access Transparency there, which records Anthropic personnel access to the data it covers.
*Recovery:* none; it can't be turned off.

**R4. Retained copies outlast a settings change.** With EFS access, workspaces configured to retain data may keep copies of API requests and responses, in Anthropic-managed storage or our own bucket. We can read a copy only if we connect **Safety Case and Transcript storage** or Anthropic flags it for our review.
*Recovery:* reconfiguring workspace or organization settings later leaves kept copies in place.